Two help desk tickets reach Ingrid, an IT administrator, on the same morning. Both developers ran Claude Code in auto mode behind the company gateway and pasted what `/status` showed. One value contains `not offered here`, and the other contains `not offered for this model`.

Both come from the **Auto mode server** row, which reports on auto mode's server-side checks, and they need different responses. A value with `not offered here` means the checks aren't available to that session, so the next step is to contact support. A value with `not offered for this model` means the session runs on an older Amazon Bedrock model. That developer should switch to a model or inference profile that auto mode supports, then restart Claude Code and read the row again.